Two tickets reach Tomás at the IT help desk on the same morning. One asks him to log an analyst out, and the other reports that a contractor has finished and should come off the company's Anthropic organization. His helper script only knows how to do the second.

The Anthropic Python SDK treats these as different beta methods on `client.beta.organization.users`.

```python
client.beta.organization.users.sign_out(analyst_id)
client.beta.organization.users.remove(contractor_id)
```

`sign_out(user_id)` signs out an organization user. It sends POST /v1/organizations/users/{user_id}/sign_out and returns a `BetaOrganizationUser`. `remove(user_id)` removes the user by sending DELETE /v1/organizations/users/{user_id}, and it returns `UserRemoveResponse`. Both take nothing but the user ID, so the method name alone decides which action happens. Tomás uses `sign_out` for the analyst and keeps `remove` for the contractor.